**`output-300k-2026-03-24` does nothing on Claude Opus 5.6**

The beta header `output-300k-2026-03-24` lifts the output limit for batch requests only on the older of these two models: it works on Claude Opus 5.5 and has no effect on Claude Opus 5.6. Consequently, a Claude Opus 5.6 batch request whose `max_tokens` exceeds the standard limit returns an error even with the header attached. The parameter is spelled `maxTokens` in Java and PHP and `MaxTokens` in C# and Go. Keep batch output inside the standard limit when migrating.